"Turn this spreadsheet into a shared app for my team." A user can give Claude that request when a group wants to work in a common web app built from its spreadsheet. A business process can be converted in the same way, into a web app for shared team use. The plugin whose Claude marketplace listing describes this use and supplies the example request is Macaly Cloud.